While debugging a training report, a support engineer finds three unlabeled identifiers in a log line and cannot tell which one is the person and which is the course. The values came from the Claude API's List Academy Enrollments endpoint, `GET /v1/organizations/academy/enrollments`, which reports members' progress in Claude Academy courses.

The prefix of each ID settles it. An enrollment ID starts with `acen_`, as in `acen_01HXYZABCDEFGH`, and appears in the `id` field. A course ID starts with `acco_`, as in `acco_tk9do23ky8ac`, and appears in `course_id`. A user ID starts with `user_`, as in `user_01WxYzAbCdEfGhJkMnPqRsTu`, and appears as `user_id` inside the `actor` object.

The endpoint accepts an Admin API key with the `read:academy` scope and is open to Claude Enterprise organizations only. It is unavailable to Claude Platform (Claude Console) organizations and to organizations with HIPAA readiness enabled.